`claude-mythos-5-2` is the model ID for Claude Mythos 5.2 on the Claude API, on Claude Models on Google Cloud (Anthropic managed), on Claude Models on Google Cloud (Google managed), and on Claude in Microsoft Foundry, where it runs on Anthropic infrastructure. Amazon Bedrock carries the model too, under an inference profile ID such as `global.anthropic.claude-mythos-5-2`. Access is limited to organizations verified through Anthropic's verification programs.